**Matching Okta token claims in a Claude API federation rule**

A federation rule links tokens from an outside identity provider to an Anthropic service account. It belongs to Workload Identity Federation (WIF). With Okta as the provider, a service application obtains an OIDC access token through the OAuth 2.0 `client_credentials` grant, usually proving itself with `private_key_jwt` so that no shared secret is stored. The resulting signed JSON Web Token (JWT) goes to Anthropic, which exchanges it for a short-lived access token.

Writing the rule starts with knowing what Okta puts in that JWT. For a `client_credentials` service app, two claims are predictable: `iss` is the authorization server's issuer URL, and `sub` is the application's Client ID.

Because `sub` names the application, the standard rule matches on it through `subject_prefix`. For an app whose Client ID is `0oa1b2c3d4e5f6g7h8i9`, the rule looks like this:

```json
{
  "name": "okta-pipeline",
  "issuer_id": "fdis_...",
  "match": {
    "subject_prefix": "0oa1b2c3d4e5f6g7h8i9",
    "audience": "https://api.anthropic.com"
  },
  "target": { "type": "service_account", "service_account_id": "svac_..." },
  "workspace_id": "wrkspc_...",
  "oauth_scope": "workspace:developer",
  "token_lifetime_seconds": 600
}
```

The `match` object describes the incoming Okta token. The `target` names the service account, and the remaining fields in this example set a workspace, the `workspace:developer` scope and a 600-second lifetime.

The Client ID is not the only possible basis for a match. An administrator can optionally add a custom claim to the access token in the **Claims** tab of the Okta authorization server. The federation rule can then test that claim instead, using either the `claims` map or a `condition` written in Common Expression Language (CEL).